A hotel booking company uses Claude in three Slack channels, and its developer pastes the same advice about the reservation tools into each channel's instructions. The copies keep drifting apart.

If those tools come from one Claude Tag Bundle, the advice belongs in the Bundle's instructions. A Bundle is a named set of access, such as connectors, repositories and credentials, with optional instructions for Claude. Its instructions are separate from the ones that a Slack channel or workspace has of its own, and every place where the Bundle is attached shares one text. A single update through the Claude Tag API (beta, Claude Enterprise organizations only) therefore covers all three channels.

Because the text is shared, it can't differ by channel. Guidance for just one channel or workspace goes in Claude Tag settings instead.